During an on-call shift, Noor, a site reliability engineer at a media company, wants a one-off terminal check on a deployment bot's membership in a workspace, without writing a program.

A single curl command against the Claude API's Get Service Account Workspace Member endpoint does it:

```bash
curl https://api.anthropic.com/v1/organizations/workspaces/$WORKSPACE_ID/service_accounts/$SERVICE_ACCOUNT_ID \
    -H 'anthropic-version: 2026-10-21' \
    -H "Authorization: Bearer $ANTHROPIC_API_KEY"
```

Noor sets `WORKSPACE_ID` and `SERVICE_ACCOUNT_ID` to the two IDs she cares about. The third variable has a misleading name: despite being called `ANTHROPIC_API_KEY`, it must hold an OAuth access token with the `org:admin` scope, because this endpoint does not accept Admin API keys. She can get such a token from `ant auth login --scope org:admin` or from a workload identity federation rule. A 200 response contains the membership record, including `workspace_role`.